**How to Request a Memo from the ic-memo Skill**

The `ic-memo` skill in Anthropic's `anthropics/financial-services` repository drafts investment committee (IC) memos for private equity deals. These steps follow its workflow of gathering inputs, drafting the structure and setting the output format.

1. **Ask with a trigger phrase.** The skill responds to "prepare IC materials", "deal write-up", "recommendation memo", "write IC memo" or "investment committee memo". It suits IC preparation, a deal write-up or a formal recommendation.

2. **Supply the inputs.** In Step 1, Claude is told to collect the following, either from you or from analysis already done in the session:
   - company overview and business description
   - industry/market context
   - historical financials for 3-5 years
   - management assessment
   - deal terms: price, structure and financing
   - due diligence findings: commercial, financial, legal and operational
   - the value creation plan or 100-day plan
   - returns analysis for base, upside and downside cases

3. **Answer questions about gaps.** Where deal terms or returns are missing, the skill instructs Claude to ask for them instead of assuming values.

4. **Provide your firm's template if it has one.** The skill tells Claude to use the firm's standard memo template when the user supplies it. Step 2 of the workflow sets out a standard IC memo format for the draft.

5. **Choose a format.** Step 3 defaults to a professionally formatted Word document (.docx), and Markdown is the alternative for a quick review. Financials and returns are meant to appear in tables, not in prose alone.